A paging rule at a car-sharing service expects bad news about its Claude data bucket within five minutes of a break, then a reminder every morning until the repair. Neither expectation matches what Anthropic sends.

Organization webhooks, in beta on the Claude API, report on customer-owned storage through a check that runs once a day. An event can therefore arrive a day or more after the change in the bucket. Timing follows the check:

* `external_storage.failed` usually arrives about 15 minutes after the check that fails. While the bucket keeps failing, later checks don't send it again.
* `external_storage.recovered` usually arrives within minutes of the next daily check that passes.

So the service has to keep the incident open and generate its own reminders after the single failure event. Silence on the second day doesn't show that the bucket is fixed.